A game studio's tools programmer wants her C# app to react one way when it has sent too many requests to Claude, another way when its credentials are rejected, and a third way for everything else. She needs to know which exception each failed response turns into.

In the Anthropic C# SDK, a non-2xx response becomes an `AnthropicApiException`, and `AnthropicExceptionFactory` picks the concrete subclass by HTTP status, in three tiers. The specific types come first: `AnthropicBadRequestException`, `AnthropicUnauthorizedException`, `AnthropicForbiddenException`, `AnthropicNotFoundException`, `AnthropicUnprocessableEntityException` and `AnthropicRateLimitException`. Otherwise the factory uses `Anthropic4xxException` or `Anthropic5xxException`. A status that fits neither tier becomes `AnthropicUnexpectedStatusCodeException`.

She orders her handlers from specific to general:

```csharp
catch (AnthropicRateLimitException e) { /* ... */ }
catch (AnthropicUnauthorizedException e) { /* ... */ }
catch (AnthropicApiException e) { /* ... */ }
```